**A total slightly above the number you set**

Seeing a Claude Managed Agents (beta) session finish with more spend than its cap is consistent with how the cap works. On reaching the limit, which is priced at public list prices, the session and each thread pause, yet in-flight requests are allowed to complete and the tool calls from them execute. Up to that moment the agent acts without any constraint from the limit itself. The control behaving this way is the session budget, so choose its value knowing that some overshoot is possible.